**Q: If I resend a Claude API turn whenever streamed tool JSON won't parse, how do I avoid looping forever? Would I be swallowing API failures too?**

With `eager_input_streaming` on, the Python SDK raises `ValueError` during iteration for unparseable tool input. Count those failures, re-raise once the count exceeds 2, and reset it to 0 after a successful turn. The reset matters because the cap covers consecutive failures of one turn.

```python
json_retries = 0
while True:
    try:
        with client.messages.stream(
            model="claude-opus-5-6", max_tokens=64000,
            tools=tools, messages=messages,
        ) as stream:
            for event in stream:
                pass
            response = stream.get_final_message()
        json_retries = 0
    except ValueError:
        json_retries += 1
        if json_retries > 2:
            raise
        continue
    # Add here: handle response, then break or extend messages
```

API errors are not `ValueError`, so they propagate past this handler.